**Is the cookbook's Wolfram tool only meant for arithmetic?**

*I think of Wolfram Alpha as a calculator. Does the Claude example present it to the model that way, or more broadly?*

More broadly. In the Claude Cookbook's Python recipe for the Wolfram Alpha LLM API (April 3, 2024), the tool named `wolfram_alpha` carries a `description` field, the text that tells Claude what the tool does:

```python
"description": "A tool that allows querying the Wolfram Alpha knowledge base. Useful for mathematical calculations, scientific data, and general knowledge questions."
```

That wording says the tool queries the Wolfram Alpha knowledge base and names three uses: mathematical calculations, scientific data and general knowledge questions. The recipe's sample questions cover a similar spread, asking for a square root, the Earth-to-Mars distance and the five most populous countries.